The written guidance that applies to Claude in a newsroom's sports channel on Slack is longer than what Devon, the desk's technical lead, remembers writing. He wants to see where each part came from and in what order.

Devon can read the channel with the `anthropic_beta_claude_tag_slack_channel` data source in the Anthropic Terraform provider, which is in public beta. It describes a Slack channel set up for Claude Tag. Its `sources.instructions` attribute is a list because several settings levels can contribute text to `instructions`. The list holds every contributing level, broadest first, in the order their text is joined, and it is empty when none contributes. Entries use the same six read-only nested attributes as `sources.guest_policy`: `default`, `slack_channel`, `slack_default`, `slack_grid_channel`, `slack_parent_channel` and `slack_workspace`. Setting `include_inherited = true` takes the levels above the channel into account.

```hcl
data "anthropic_beta_claude_tag_slack_channel" "sports" {
  find_one_by = {
    slack_workspace_id = "T0123ABCD"
    slack_channel_id   = "C0456EFGH"
  }
  include_inherited = true
}

output "instruction_levels" {
  value = data.anthropic_beta_claude_tag_slack_channel.sports.sources.instructions
}
```